Two overrides on the same rate limit group can be set for a Claude workspace in one request, provided they concern different limiter types and each new value is an integer that is zero or greater. Whatever the request leaves unnamed, such as output tokens per minute below, keeps its current value. The pairs of `type` and `value` travel in the `limits` array of the Rate Limits API's `POST /v1/organizations/workspaces/{workspace_id}/rate_limits/{rate_limit_id}` (Admin API; not available on Claude Platform on AWS), which takes one or more entries.

```json
{
  "limits": [
    { "type": "requests_per_minute", "value": 1000 },
    { "type": "input_tokens_per_minute", "value": 500000 }
  ]
}
```